**Q: We run both Claude Opus 5 and Claude Opus 5.6. Is fast mode in the same state for the two, and how do they compare with the other models?**

They differ. For Claude Opus 5 (`claude-opus-5`), fast mode is in research preview. For Claude Opus 5.6 (`claude-opus-5-6`), it is available on Claude Models on Google Cloud, in both the Anthropic managed and the Google managed versions.

Fast mode, the premium option for higher output tokens per second, supports five models in total. The remaining three have it available:

- Claude Opus 5.5 (`claude-opus-5-5`)
- Claude Fable 5.2 (`claude-fable-5-2`)
- Claude Mythos 5.2 (`claude-mythos-5-2`)

Check the platform list for whichever model you choose, and whether it needs the `fast-mode-2026-02-01` beta header, which some models require in Messages API requests.